Months ago, an operations engineer saved a batch of session IDs from the Claude Compliance API in a spreadsheet. When she looks them up again today, some of the oldest return 404, and she suspects that the spreadsheet mangled the values.

Retention can explain it. The endpoint `GET /v1/compliance/apps/sessions/local/{local_session_id}` enforces retention at the moment the response is served. A local session is made up of inference calls, and once every one of those calls has aged out, the lookup returns 404 even though the ID was valid when she recorded it.

A session that has only partly aged out still comes back. In that case the older calls are no longer reflected, and `created_at` shows the earliest call that remains. Her script should therefore handle a 404 on an old ID as an expected result and continue with the next row.